Where a workload runs determines whether Claude Sonnet 4.5 is still an option. On platforms that Anthropic operates, the Claude API among them, this model is retired and no longer available. Amazon Bedrock sets its own schedule, and its `bedrock-runtime` continues to serve Sonnet 4.5. A developer on an Anthropic-operated platform who still has Sonnet 4.5 in a configuration file should move to the suggested model, Claude Sonnet 5.6, by using the ID `claude-sonnet-5-6`.